**Recording a Zoom meeting to MP4 locally**

Producing a local MP4 recording with the Zoom Windows Meeting SDK raises three topics: the workflow for requesting permission, the difference between gallery view and active speaker, and how to monitor the encoder, `zTscoder.exe`. Anthropic's knowledge-work-plugins GitHub repository holds a partner-built Zoom plugin whose zoom-meeting-sdk-windows skill addresses these topics in a single document, the Local Recording Guide.